**Q: How many encryption keys should I ask our cloud team to provision for CMEK on Claude Enterprise? I was guessing one per department.**

Ask for one. A Claude Enterprise organization can have only one customer-managed encryption key (CMEK), and that key protects the whole organization. The scope isn't an individual workspace, so a key for each department within the same organization isn't an option.

Per-workspace scoping belongs to other products. On Claude Platform, Claude Platform on AWS, and Claude Models on Google Cloud (Anthropic managed), a key protects a workspace, and one key can serve several of them.